**A plugin connects on turn six. Just append to `tools`?** *That's what we've always done. Moving to Claude Haiku 5.5.*

On Claude Haiku 5.5 and other preserved-thinking models, that habit breaks earlier reasoning. The set of `tools` is part of what each `thinking` block's `signature` records, so a list that grows between requests counts as an edit: the reasoning is lost (`drop_block`) or the request fails (`error`).

The Claude API supports changing tools mid-conversation with `tool_addition` and `tool_removal`. Defining a tool inside a message is also possible, in beta as `inline-tools-2026-09-15`. That beta matters for a same-name tool definition change or a connector that re-lists its tools, since neither has a natural append-only form without it.